According to the competitive-brief skill in Anthropic's product-management plugin, four factors determine the right strategic response to a market trend: your competitive position, your customer base, your resources, and how fast the trend is moving. The responses being chosen among are Lead (invest early), Fast follow (move after early demand signals), Monitor (track without investing yet) and Ignore (decide it is not relevant and document why).